**A Cowork project for recurring debriefs**

A Claude Cowork project created from a role folder keeps that role's competency rubric and instructions attached. The role folder is the one that holds the hiring files for a position, for instance a Senior PM Growth opening. This setup suits a recruiter or hiring manager who runs interview debriefs every week and has Cowork turn scorecards into a brief each time.